A benchmark that runs without asking you anything needs all of its material stored with it. When you have Claude save your five-item personal benchmark, tell it to copy in the five inputs and the passing criteria word for word, and to show you the result afterward. The place where this material is stored is the skill, and the instruction comes from Claude Academy's beta course "AI Fluency for Scientists."